Kenji administers Claude Code on Amazon Bedrock for a small robotics firm. He is content with the models Claude Code picks by default, but he wants their IDs to start with `global.`. His workaround has been typing out a full ID for each model family, which also freezes the versions.

The better fit is `ANTHROPIC_BEDROCK_REGION_PREFIX`, set instead of pinning. It keeps the built-in default models and changes only their preferred prefix:

```bash
export ANTHROPIC_BEDROCK_REGION_PREFIX=global
```

Now the `opus` alias, the short name for the Opus family, resolves to `global.anthropic.claude-opus-5-6`, which is the built-in default carrying his prefix. Pinning works differently: `ANTHROPIC_DEFAULT_OPUS_MODEL='us.anthropic.claude-opus-4-8'` makes `opus` resolve to precisely `us.anthropic.claude-opus-4-8`. Claude Opus 5.6 has data retention requirements on Amazon Bedrock, so Kenji should review them before deploying.